Three ski resorts and a head office share one Claude Enterprise tenant. The operator's developer is writing an audit pipeline that records what happens across all of them and has no use for anyone's conversations.

The Activity Feed of Claude's Compliance API supplies those events, at `GET /v1/compliance/activities`. A pipeline that consumes nothing else needs a Compliance Access Key with one scope, `read:compliance_activities`. The scopes for user data, deletion and organization data can stay unselected.

Coverage decides how many events arrive. A Claude Enterprise tenant has one parent organization, and the workload organizations beneath it are its linked organizations. A key covering the parent reads events for the parent and every linked organization, so one key serves all three resorts. That kind of key is created under Centralized Management at admin.claude.com, whereas a single-organization key accesses only its own organization.